### Autoloaders asked for `string` by structured output models in PHP

An autoloader that receives a request for a built-in type name such as `string` from Anthropic's PHP SDK may be seeing the behavior of a release older than 1.21.0. Those releases resolved a class for each structured output property holding a value, whatever that value was. Version 1.21.0 of anthropic-sdk-php (2026-12-14) narrowed the lookup to properties whose value is an array. The method involved is `fromArray()`, on the `StructuredOutputModel` class.